**Looking through a Plugin's version history**

To review the versions that a Plugin holds on the Claude platform, with the most recent one leading, call `GET /v1/organizations/plugins/{plugin_id}/versions`. If only one is needed, whether a particular version identified by ID or simply the newest, add a segment and call `GET /v1/organizations/plugins/{plugin_id}/versions/{version}`. In the beta organization Plugins API these are List Plugin Versions and Get Plugin Version, respectively.